**How to update an external key config in the Claude API and check that the key works**

The beta External Keys endpoints of the Claude API let an organization change one of its external key configs and test it against the customer's KMS (key management service).

**1. Send the change.** Update External Key is called with the `POST` method on the config's own path:

```
POST /v1/organizations/external_keys/{external_key_id}
```

The update is partial. Include only the fields that should change, because any field omitted from the request keeps its current value.

**2. Run a validation.** Append `/validate` to the same path:

```
POST /v1/organizations/external_keys/{external_key_id}/validate
```

This operation validates the config against the customer's KMS through a roundtrip, meaning an encrypt step followed by a decrypt step.

**3. Do not judge the key by the status code.** Both a passing and a failing validation come back as HTTP 200, since in either case the operation completed. The verdict on the key is in the `status` field of the body.

**4. Read the body.** The response is an `ExternalKeyValidateResponse`, whose `type` is `"external_key_validation"`. A passing result looks like this:

```json
{
  "type": "external_key_validation",
  "error": null,
  "status": "success"
}
```

The value `"success"` means the encrypt/decrypt roundtrip succeeded, and `error` is null. The value `"failure"` means the roundtrip either failed or timed out, and `error` then contains the error message.